Tags on a classic claude.ai project normally carry over during an upgrade, which archives the classic project and creates an upgraded project with its own ID in the new projects experience. There is a dated exception. Projects upgraded on or before November 30, 2026, might need their tags added again. Project tags are a beta feature on Claude Platform.